**Q: I'm new to desktop support. A user double-clicked the Claude Desktop `.msix` on her Windows laptop and the install failed. She has a normal account. Did she get a bad download?**

Her account type is enough to explain it. The Claude Desktop `.msix` package registers a Windows service that Cowork, the app's agentic workspace, relies on. Because of that service, an install run by a standard user fails, and anyone installing the package by hand needs to be a local administrator. For a Claude for Government fleet, avoid self-installs: have a management system such as Intune or Configuration Manager provision the package for all users from the system account, or provision it from an elevated PowerShell session.